While reviewing traces for a live tutoring app, Hana notices that the long-running event feed from Claude never shows success, even on days without complaints. She wonders whether every connection is silently breaking.

This follows from how Anthropic's OpenTelemetry spans treat streams. A stream's span ends when the stream ends, and the status depends on how that happens:

- If the application closes the stream before the Claude API does, the span's status is unset.
- If the API closes the stream without a failure, the API span is `OK`.
- For a stream that never completes, such as `anthropic.sessions.events.stream`, the Anthropic SDK span has unset status, or `ERROR` if the stream fails.

Hana's feed is `anthropic.sessions.events.stream`, so an unset status on its SDK span is the expected result. To find real breakages, she looks for SDK spans of that name with the status `ERROR`.